**What must my data have before I train anything with the scvi-tools skill?**

The scvi-tools skill in Anthropic's bio-research plugin names three critical requirements. First, raw counts are needed, because scvi-tools models require integer count data. Second, the genes should be narrowed to 2000-4000 highly variable genes (HVGs). Third, batch information has to be given for integration, which is done through the `batch_key` argument. The first and third requirements meet in the setup call that the skill shows:

```python
scvi.model.SCVI.setup_anndata(adata, layer="counts", batch_key="batch")
```

Here `layer="counts"` points the model to the raw counts stored in the AnnData object `adata`, and `batch_key="batch"` supplies the batch information.